The support lead at an online language school wants her agents to draw on a student's page and scroll it during help sessions. She asks an engineer which options he needs to look at when the tool is set up.

For the Zoom Cobrowse SDK, the `zoom-cobrowse-sdk` skill in the partner-built Zoom plugin (anthropics/knowledge-work-plugins) lists five initialization settings:

```
allowAgentAnnotation
allowCustomerAnnotation
piiMask
remoteAssist
multiTabSessionPersistence
```

The skill maps goals to these settings. For adding annotation tools it points to `allowAgentAnnotation` and `allowCustomerAnnotation`. For hiding sensitive data from agents it points to `piiMask`, and for letting agents control the customer's page it points to `remoteAssist`. The engineer therefore starts with `allowAgentAnnotation` and `remoteAssist`. All five settings, including `multiTabSessionPersistence`, are documented in `references/settings-reference.md`.